# Reading the catch block of a streaming tool runner, condition by condition

One `if` statement decides whether a failed turn gets another try in TypeScript code built on the Claude API's beta tool runner (`client.beta.messages.toolRunner` with `stream: true`).

```typescript
class TruncatedToolInput extends Error {}

for (let attempt = 0; ; attempt++) {
  try {
    for await (const messageStream of runner) {
      const message = await messageStream.finalMessage();
      attempt = 0;
      // stop_reason checks may throw TruncatedToolInput
    }
    break;
  } catch (err) {
    if (err instanceof Anthropic.APIError || err instanceof TruncatedToolInput || attempt >= 2) {
      throw err;
    }
    runner = client.beta.messages.toolRunner({ ...runner.params });
  }
}
```

**`err instanceof Anthropic.APIError`.** Genuine API errors leave the wrapper at once. Two failures do not belong to this class: a connection lost mid-stream, and tool-input JSON that the SDK is unable to parse. Those fall through to the last line, where a new runner re-issues the turn.

**`err instanceof TruncatedToolInput`.** The application defines this class and throws it on purpose in two cases: a tool input was cut off, with the message ``tool input cut off by ${message.stop_reason}``, or the stop reason was `schema_enforcement_failed`. Since it is not an API error, it needs its own condition to avoid being retried.

**`attempt >= 2`.** The `for` header has no exit condition, so this comparison is what limits retries, and the `break` closing the `try` block is what ends a successful run. The assignment `attempt = 0` after each completed turn changes the meaning of the limit. It counts failures in a row, so a long conversation with scattered network drops keeps going, while a turn that keeps failing surfaces its error.